**Has Anthropic shared anything about how its own data engineers use Claude Code?**

Yes. "Claude Code for Data Engineering" is an on-demand webinar from Anthropic, listed on claude.com, and its subject is Anthropic's own data engineering team. The session covers how that team hands much of its reactive work to Claude. Reactive work here means the fire drills of the job, such as chasing down a broken pipeline after the fact. Two kinds of material are promised: a walkthrough of the failure modes to watch for, and demos of the Claude Code workflows that the team says it uses every day.